A dynamic workflow draws its agents from one of two sources in Claude Managed Agents (beta). The workflow, a program that the session's agent writes to run many agents in the background and combine their results, can define the agents itself. Alternatively, it can pick them from a list that the developer supplies. Once the server is executing the workflow as a run, the developer follows that run by its phases.